# Troubleshooting oversized requests in a Claude API study-notes app

Students upload course material and receive notes from Claude. Each entry pairs an observation with a fix and the case where that fix does not apply.

**Occasional requests are enormous.** User-supplied input has no upper bound. Put token counting in front of the model call as an ingestion gate, so that the size is known before the material is submitted.

**Whiteboard photos and lab spreadsheets inflate the context.** Downscale images to the size that the task needs. For tables and PDFs, use the Files API together with code execution. Leave code execution out when there is nothing to extract or compute, because the sandbox then adds tokens without doing useful work.

**The full department style guide rides along in every prompt.** Move it behind a tool or skill if a typical call uses only one section. Keep it in the prompt when each call needs most of it, or when the eval (the app's scored test set) shows misses on cases that turn on rules the model has to look up.

**Notes run much longer than students want.** Specify the output shape with an example. Treat `max_tokens` as a backstop, and add a stop-sequence sentinel, a marker that ends the response, for early exits.

**End-of-term summaries take the same path as live questions.** No one is waiting on those summaries, so they belong on the Batch API. Live questions have a student waiting for the reply, and batching is the wrong choice for them.